**Tightening a key for an agent that forwards reader text**

A community newspaper's agent turns reader-submitted event listings into calendar entries through a publishing API. The editor handed over an admin key that can also delete articles, and the developer wants to reduce what could go wrong.

Two measures apply to an `environment_variable` vault credential in Claude Managed Agents (beta), where the secret replaces a placeholder at egress.

First, create it with `"injection_location": {"header": True}` (Python). Request payloads are often assembled from content the agent is working with, such as these listings, which makes the body the broader exposure surface. Most services read an API key from a header, so header-only is the narrower configuration.

Second, swap the admin key for one limited to the permissions the agent needs. The agent can do anything the key allows, so extra permissions increase the potential damage if it behaves unexpectedly.